At an eight-person game studio, Lena runs a server that forwards the team's Claude Code requests to a model provider. The studio has no tool for pushing files to laptops, so she can't configure anyone's machine centrally.

Claude Code can still connect to her server, an LLM gateway. Without managed-settings distribution, an administrator hands developers the values to set themselves. Lena sends each person:

- The gateway URL, which goes in `ANTHROPIC_BASE_URL`
- Their personal credential
- The variable to put the credential in: `ANTHROPIC_AUTH_TOKEN` for a bearer-token gateway, or `ANTHROPIC_API_KEY` for an `x-api-key` gateway
- Any conditional variables that her setup needs, with their values

Her gateway reads bearer tokens, so her message names `ANTHROPIC_AUTH_TOKEN`. Afterward, each developer opens the **Status** tab of `/status` and looks for a base URL line that shows the gateway address.